**Questions and answers: what Adspirer Marketing Analytics covers**

*Which ad platforms can Adspirer's Marketing Analytics plugin for Claude report on?*
It covers Google, Meta, TikTok, LinkedIn, Amazon, Microsoft, ChatGPT and Walmart Ads. Google Analytics 4 (GA4), Search Console and Tag Manager are covered as well.

*What numbers does it report?*
The plugin reports spend, clicks, conversions, CPA (cost per acquisition) and ROAS (return on ad spend), and it offers a blended view across channels.

*Why are there two reporting skills?*
They work at different scopes. `adspirer-analytics-cross-channel` combines platforms into a blended report that includes trends by channel. `adspirer-analytics-platform-reports` stays with one platform and goes down to campaigns, ad groups, ads, keywords, search terms, audiences or products.

*Can it tell whether conversion tracking is set up correctly?*
The `adspirer-analytics-conversion-tracking` skill is built for that question. It audits and grades tracking on Google, Meta, LinkedIn and other channels, and it also examines GA4, Tag Manager and the Meta Pixel.

*Where does its information about competitors come from?*
The `adspirer-analytics-competitor-research` skill researches the ads that competitors are running from public ad libraries. The same skill finds wasted ad spend, and it is intended for questions such as where budget is being wasted.